**Bringing saved Claude Science work into Claude**

Someone with saved work in the old Claude Science desktop app has not lost it, because the end of access deletes nothing they saved. The address for adding that work to Claude is claude.ai/move-claude-science. The move matters because Claude Science now lives inside Claude and the separate app has been shut down. Enterprise access ran until January 8, 2027, and access otherwise stopped on December 16, 2026. Downloading a fresh copy of the desktop app is no longer possible.